# Two views of the same link

Linked billing, a beta capability of Claude Platform OAuth, divides information unevenly between the customer who pays for Claude API usage and the developer whose app generates it.

The customer's view is the fuller one. A member with the Admin or Billing role opens the Linked platforms page of the Claude Console (https://platform.claude.com/keys/linked-platforms) and sees what the app has cost this month. Clicking the app offers **Set spend cap** or **Edit spend cap**, which control the monthly amount that the app may bill. The same click leads to **Unlink**, which asks for confirmation in a dialog box.

Anthropic also writes to the customer. Emails go out when linking completes, when spend reaches 80 percent of a cap, and when it reaches the cap, although a $0 USD cap triggers no cap emails. Among the ways that a connection can end, two send email: the customer unlinking, where the message leaves out who did it, and the app's back end ending the connection through the API. Messages about linking and unlinking link to Linked platforms. Certain organizations get no emails.

The developer sees less, in three respects:

- **Unlinking is unannounced.** No webhook event fires and no email arrives, so the developer chooses how frequently to check that each customer remains linked.
- **Caps are hidden.** Neither the amount nor the portion used is visible to the app.
- **Email is unreliable as a channel.** Anthropic doesn't guarantee that a message is sent or delivered.

For each gap, the product team decides what the app itself tells customers.